**Design note: the shape of `batch_tool` input**

The Claude Academy course "Claude with Amazon Bedrock" defines a batch tool, through which Claude can invoke several other tools in one call. This note explains its schema and what the schema means for the Python code that handles it.

```json
{
  "name": "batch_tool",
  "description": "Invoke multiple other tool calls simultaneously",
  "input_schema": {
    "type": "object",
    "properties": {
      "invocations": {
        "type": "array",
        "description": "The tool calls to invoke",
        "items": {
          "type": "object",
          "properties": {
            "name": {
              "type": "string",
              "description": "The name of the tool to invoke"
            },
            "arguments": {
              "type": "string",
              "description": "The arguments to the tool, encoded as a JSON string"
            }
          },
          "required": ["name", "arguments"]
        }
      }
    },
    "required": ["invocations"]
  }
}
```

**One top-level property.** The input has a single property, `invocations`, which is a required array with one item per tool call.

**Two fields per item.** Every invocation must supply `name`, the tool to call, and `arguments`, the input for that tool. Both are required and both are strings.

**Arguments travel as text.** It is easy to assume that `arguments` is a nested object, but the schema declares a JSON-encoded string. The handler therefore decodes the value before giving it to the target tool:

```python
args = json.loads(invocation["arguments"])
```

**The handler receives the input whole.** In the dispatcher function `run_tool`, other tools get their input unpacked with the splat operator (`**`). The batch handler, `run_batch`, differs because it needs the raw structure in order to read `tool_input["invocations"]`, so it is called without `**`:

```python
return run_batch(tool_input)
```